**`client.skills.versions.create` (Anthropic Python SDK)**

`client.skills.versions.create` creates a new version of a custom skill that already exists. A custom skill packages an organization's own workflows and knowledge for Claude. The method takes `skill_id`, which identifies the previously uploaded skill, and `files`, which is built by passing the path of the skill's local directory to `files_from_dir`. The Skills API is generally available in SDK 2.x, so `client.skills` needs no beta header.

```python
from anthropic import Anthropic
from anthropic.lib import files_from_dir

client = Anthropic(api_key=API_KEY)
version = client.skills.versions.create(skill_id=skill_id, files=files_from_dir(skill_path))
```